**How do I get a Managed Agents subagent to produce text I can stream to users?**

*I'm building a UI where people watch each research worker write its findings. Is there something I have to set up on the worker itself?*

Yes, in its prompt. Claude Managed Agents (beta) previews only plain assistant text on a thread's stream, and a subagent's reply to its coordinator is never previewed. The prompt must make the subagent write its answer as a plain assistant message in its own thread first, and only then report to the coordinator. An instruction could read:

```
Write your answer as a plain assistant message in your own thread first.
Only after that, report to the coordinator.
```

Then open that subagent's thread stream with `event_deltas%5B%5D=agent.message` in the query string to receive the live preview.